**I'm tired of approving every shell command in Claude Code. Can I let them all through except for a handful I never want run?**

Yes, by combining an allow rule with a hook. First, put `"Bash"` in your allow list so Bash commands run without prompts:

```json
{
  "permissions": {
    "allow": ["Bash"]
  }
}
```

Second, register a PreToolUse hook, a custom shell command that Claude Code runs before the permission prompt, and have it reject the specific commands you want blocked. This works because a hook that exits with code 2 stops the call before rules are evaluated, so the broad allow rule can't rescue it. Matching deny and ask rules still apply. In a setup lacking managed settings, a `managed-mcp.json` file, and a Team or Enterprise `/login` credential, an installed `tool.check` mod can approve a hook-blocked call.